Priyanka runs her company's LLM gateway and wants to split Office assistant usage by employee for departmental chargeback. She looked through the identifiers on incoming requests for an email address and found none.

This is expected when Claude for M365 is managed from the Enterprise Admin Console. Members sign in with a Claude account, yet the identifiers on their model requests include neither an account ID nor an email address.

The member can still be identifiable by another route. With Microsoft sign-in, the token that the add-in sends to the organization's gateway or Foundry resource identifies the member. If Priyanka's deployment uses Microsoft sign-in, that token, and not the request identifiers, is what tells her gateway who made a request. It would be inaccurate for her to describe these requests as anonymous.